**Cost jump between 5% and 10% of turns delayed**

Doubling the share of delayed turns from 5% to 10% changed a near tie into a wide gap in Anthropic's triage benchmark on Claude Sonnet 5.5. The first case showed a 5% average premium that was not distinguishable from variation between runs, since the waits happened to hit short cached prefixes. The second showed a premium of 36% to 73%, or 54% on average. Pauses lasted 6 to 32 minutes. Both premiums are what the 5-minute prompt cache setting cost over the 1-hour setting on the Claude API.